Claude Code can review a developer's changes before they are committed. The developer points it at the working diff, the set of uncommitted changes, and asks what looks risky. The prompt template for this task, listed as "Review before commit" in the Claude Code communications kit, is:

```
look at my working diff and tell me what looks risky
```